A facilities drafter has the whole building in one CAD file, with the ground floor and a mezzanine on the same sheet, and she wants the morning report to include a map of it. The floor-view setup in the Claude for Manufacturing daily-production-report skill reads a floor plan as a PDF or an image. A DWG or other CAD file cannot be read directly, so the skill has Claude say so and ask for a PDF or image export. The setup also handles one floor per drawing. When a plan shows more than one floor or a mezzanine, Claude says so, asks for one floor at a time, and sets up the main floor first. Other floors are not supported yet, so her mezzanine stays off the map.